A student in an agent-building course wants a worked case where one tool makes sense only after other tools have run. She has sketched the steps on paper and counts a trip back to the model at almost every arrow.

The Claude Cookbook tutorial on Programmatic Tool Calling (PTC), published November 24, 2025 with `claude-sonnet-4-6`, offers that case. Its mock expense API includes `get_custom_budget(user_id)`, which checks whether an employee has a custom travel budget exception. It can only be called after expense analysis identifies who exceeded the standard $5,000 budget. Traditional tool calling needs multiple round trips: fetch team members, fetch each person's expenses, identify those over budget, then check custom budgets one by one. With PTC, a Claude API feature, Claude writes code that orchestrates this entire workflow in the code execution environment.